An email agent may need to know whether a customer request already has an owner in Asana, or what the team has said in Slack. In Anthropic's hypothetical email agent, from "Building agents with the Claude Agent SDK" (September 29, 2025), the agent simply calls tools such as `get_asana_tasks` or `search_slack_messages`, and a Model Context Protocol (MCP) server handles the rest. Because more pre-built integrations keep appearing, Anthropic says, new capabilities arrive quickly and developer attention can stay on how the agent behaves. It attributes this to the growing MCP ecosystem.